Amara is a freelance editor contracted by an agency to keep its customers' sites supplied with articles. Today she needs to see which sites exist, write a post for a bakery and put it live. She asks which actions she has for this from within Claude.

The agency uses Lindo AI, a website builder platform for agencies, and the Lindo AI extension for Claude offers five tools for working with websites, pages and blog posts: `create_website`, `create_page`, `create_blog`, `publish_blog` and `list_websites`. For Amara's task, `list_websites` matches her need to see the sites, `create_blog` matches writing the post, and `publish_blog` matches putting it live. Creating and publishing a blog post appear as two separate tools in the Claude marketplace listing. If the bakery later wants a new page or a new site, `create_page` and `create_website` are the relevant tools.